**Q: I'm mapping out what the Clio plugin exposes to Claude. What are the tools for handling documents called?**

Eight of the tools listed for the Clio plugin relate to documents: `attach_document`, `get_file_status`, `show_documents`, `list_collections`, `read_review_table`, `list_output_documents`, `get_output_document` and `export_document`.

For context, the plugin's document work includes drafting memos, letters, clauses and motions that export to Word or PDF. It also includes reviewing a set of contracts or filings, which produces a review table, meaning a table with one row per document and one column per question. The plugin requires Clio Work, and the features available depend on the user's plan.